A platform engineer at a grocery chain built an in-house link between Claude and the company's inventory system. He has heard that admins can now grant access to well-known vendor tools centrally, and he wonders whether something homegrown is left out.

It is not excluded. Claude's enterprise-managed auth, announced on June 18, 2026, lets admins provision MCP connectors through their identity provider, and Anthropic says it is the first implementation of the Enterprise-Managed Authorization extension to the Model Context Protocol (MCP). Because the feature is built on an open standard, any connector can support it, including the custom connectors that a company's own teams build. According to Anthropic, they all work the same way for every Claude customer. The engineer's route is to implement that open extension to the MCP authorization spec in his inventory connector.